**I created a new design system in Claude and got a blank page asking "Not sure where to start?" What now?**

That empty page is the normal starting point. It shows a card for each way to fill in the design system, including Sync from GitHub, Build from connectors and Upload brand files. Pick the one that matches where your brand is kept, and Claude gets going in the conversation beside the page. Upload brand files works in a slightly different order: you add your files first, then choose Create design system. Design systems, which teach Claude your brand, are in beta on Pro, Max, Ultra, Team and Enterprise plans and aren't on the Free plan.